**`date` on the Get Skill Usage endpoint**

`date` is an optional query parameter of the Claude API's Get Skill Usage endpoint (Claude Enterprise plans, API key with the `read:analytics` scope). It selects the single day for which skill usage is returned. The value is a UTC date in YYYY-MM-DD format and cannot be earlier than 2026-01-01. A request uses either `date` or `starting_date`, which begins a date range, but not both.

```http
GET /v1/organizations/analytics/skills?date=2026-03-02
```